An engineer adding sales analysis to a bookshop's inventory dashboard wants Claude to run code on Anthropic's servers. She has written custom tools before, each with a name, a description and an `input_schema`, the JSON Schema that describes a tool's inputs. She is now stuck drafting a schema for "the code to run."

No schema is needed. The Claude API's code execution tool, which runs code in a sandboxed container on Anthropic's infrastructure, is simply declared in the `tools` array. In Python:

```python
tools = [{"type": "code_execution_20260120", "name": "code_execution"}]

response = client.messages.create(
    model="claude-opus-5-6",
    max_tokens=16000,
    messages=messages,
    tools=tools,
)
```

The declaration has two fields. The `type` is `code_execution_20260120` and the `name` is `code_execution`. She can discard the draft schema, since those two values are the whole definition.